**Migration note: retiring a "quote your sources" prompt (Claude API, Python SDK)**

Our gardening help bot used to end its prompt with an instruction to copy out supporting quotes. We replaced that instruction with citations, the Claude API feature that grounds responses in documents we provide and returns the exact passages behind each claim. Those passages let us check answers and display sources to readers.

The new call sends the article as a `document` block with citations switched on, followed by a `text` block that holds the question:

```python
import anthropic

client = anthropic.Anthropic()

response = client.messages.create(
    model="claude-opus-5-6",
    max_tokens=1024,
    messages=[
        {
            "role": "user",
            "content": [
                {
                    "type": "document",
                    "source": {
                        "type": "text",
                        "media_type": "text/plain",
                        "data": "Basil needs full sun. Mint tolerates shade.",
                    },
                    "title": "Herb notes",
                    "context": "Article from our help center.",
                    "citations": {"enabled": True},
                },
                {"type": "text", "text": "Which herb grows in shade?"},
            ],
        }
    ],
)
print(response)
```

Three advantages over the prompt-based method drove the change.

1. **Valid pointers.** The API parses citations into defined response formats and extracts the quoted passage, the `cited_text` field, directly. As a result, every citation is guaranteed to point validly into a document that we supplied.
2. **Better quote selection.** Anthropic's evaluations found the feature significantly more likely to cite the most relevant quotes than approaches that rely purely on prompting.
3. **Possible savings.** Our old prompt asked Claude to output direct quotes. The `cited_text` field is excluded from the output token count, so a setup like ours might cost less. We treat that as a possibility to measure and not as a promise.